**One internal status page for limits, usage, and cost: which APIs feed it?**

*Claude Models on Google Cloud (Anthropic managed). I'd also like to know where to eyeball the same data by hand.*

You need two APIs. The Rate Limits API reads your organization's rate limits, and the Usage and Cost Analytics API (beta) answers usage and cost queries. Both use the base URL without the workspace. Authenticate with Google Cloud credentials, since this offering doesn't support API keys, including Admin API keys. Among the three predefined IAM roles, only `roles/claude.admin` allows the usage and cost calls.

For manual checks, open the Claude Console. Limits are on the **Rate limits** page (`platform.claude.com/spending/rate-limits`), while consumption and charges are on the **Usage** and **Cost** pages.